`option.WithDebugLog(nil)` is a request option in the Anthropic Go SDK that might be helpful while debugging. It lives in the `option` package, whose options can be supplied either to the client or to individual Claude API requests. The following snippet attaches it at the client level:

```go
client := anthropic.NewClient(
	option.WithDebugLog(nil),
)
```